# Case walkthrough: following a slow `claude -p` job through its trace

A build service launches Claude Code with `claude -p`, with beta OpenTelemetry tracing enabled, and passes its W3C trace context in the `TRACEPARENT` environment variable. One job runs long, and an engineer investigates.

She opens the turn's root span, `claude_code.interaction`, and finds `parent.source` set to `env`, confirming that it parented under the inbound `TRACEPARENT`. A value of `none` would have meant a separate trace. She notes `interaction.sequence` as well, a counter that starts at 1 and runs per Claude Code process, not per session.

The logs hold a `tool_decision` event for a Bash call that a permission rule decided. Its `span_id` leads to `claude_code.tool.blocked_on_user`, the permission-wait span. The same would hold had the permission mode, a terminal prompt answer, or an Agent SDK `canUseTool` callback made the decision. The matching `tool_result` event came from the main session, outside subagents and Code Mode, so its IDs point to the interaction span. To reach the `claude_code.tool` span from either event, she matches on `tool_use_id`.

That tool call looks normal, so she turns to the `claude_code.llm_request` spans, which record model requests. One has `success` equal to `false`, so it also reports the HTTP status in `status_code` and the message in `error`. The machine runs v2.1.268 or later, and `error_class` reads `server_overload`.

The failed span has an `agent_id`, so a subagent or teammate issued it, because main-session requests lack that attribute. It has no `parent_agent_id`, the identifier of the spawning agent, which is absent for the main session and for agents spawned directly from it. She concludes that the main session started this agent.